Why would Google block a person from the Claude Console for Claude Models on Google Cloud (Anthropic managed) without offering a consent screen? Google can do that when the organization's setting for third-party apps isn't **Allow users to access any third-party apps**. Restricting Google services is another reason an administrator might need to allow the app. The setting to inspect sits in the Google Admin console at **Security > Access and data control > API controls > Settings** and is called **Unconfigured third-party apps**.